A design studio's office manager notices that a freelancer added Claude to her own Google Docs in minutes, while staff on company accounts cannot. He wonders whether a different Claude subscription would let employees install it themselves.

Changing plans would not alter this. Claude for Google Workspace, the extension that adds a Claude sidebar to Docs, Sheets, and Slides, can be installed in two ways: by a person for themselves, or by an administrator for the organization. Which route is open depends on the Google Workspace admin's Marketplace settings, not on the Claude plan.

The plan only decides eligibility for the beta, which covers Pro, Max, Ultra, Team, and Enterprise. His next step is to ask the Workspace admin either to allowlist Claude so that staff can install it, or to install it for them.